**Twenty-minute pauses versus multi-hour pauses**

Two applications both use prompt caching on the Claude API. In the first, requests arrive about twenty minutes apart; in the second, they arrive a few hours apart. Both have gaps beyond five minutes, which is the point where cache lifetime needs attention. The first can bridge its gaps with either a keep-alive or the longer cache lifetime known as the 1-hour TTL (time to live). The second gains nothing from that TTL, since one hour does not stretch to its next call.